Finding out who owns a piece of work on the Model Context Protocol (MCP) Skills extension, how far along it is or what has priority takes more than reading the Skills Over MCP Working Group charter, since those details are maintained elsewhere. Proposals, implementation work and coordination, with links out to the SDK or client issues where the implementation lives, are all tracked in the modelcontextprotocol/ext-skills issues.